Roughly 50+ agents, each with a name, an owner and one job, were running at ABC Legal within a month. The growth started with 15 non-developer builders, who each had a working agent inside a week and went on to train their own teams. According to Anthropic's customer story of August 17, 2026, most stages of the legal filing process and the surrounding operations now have an agent. The 15 builders were the U.S. legal document delivery company's steering committee, and the platform was Claude Managed Agents.